Owen joined an agency last week and was handed a client's Phoenix project. His colleague set up Elixir language support in Claude Code for him, but he is unsure what kind of request makes sense to try first.

The marketplace listing for the Elixir LS plugin, which integrates the ElixirLS language server with Claude Code, suggests example prompts like these:

- "Find all compiler warnings in this Phoenix project"
- "Refactor this GenServer module"
- "Explain what this Ecto changeset pipeline does"

The three cover finding problems, restructuring code and explaining existing code. The first suits Owen's situation well, since the enabled plugin gives Claude Code access to real-time compiler diagnostics from ElixirLS. Once installed, the plugin activates automatically on Elixir files, so he can type any of these prompts while the language server runs in the background.